Right after a successful browser sign-in, a developer's Java quiz-grading service gets a 401 from the Claude API. Terminal commands on the same Mac work, so she is tempted to paste a key into the code to get moving.

A 401 or a credential error is how a config folder mismatch shows up: the SDK is looking for the login in a different folder from the one where the Anthropic CLI (`ant`) saved it. On Linux and macOS this happens to the Python, Java, Ruby and PHP SDKs when `XDG_CONFIG_HOME` is set.

The fix points the SDK at the folder that `ant` uses. She runs `ant auth status`, reads the `Config dir` value and sets `ANTHROPIC_CONFIG_DIR` to it in the service's environment:

```sh
ant auth status
export ANTHROPIC_CONFIG_DIR="<Config dir value>"
```